**Using `ToolError` to control error wording**

`ToolError` lets a browser driver choose the words that Claude reads about a failure. Catch exceptions in your members (the driver's browser actions), then raise `ToolError` in Python or throw it in TypeScript, with your own text and no local paths. The beta SDK browser toolset won't hide paths for you in a member's error text, the line returned by an action like `left_click`, a failed download's error, or a dismissed dialog's message. A `ToolError` from a URL policy, file policy or `confirm` callable also reaches Claude as written.